**A response that someone stopped**

Owen, an accountant, asked Claude in a shared Slack thread to reconcile two expense lists, then left for a meeting. He came back to no answer, only a notice ending `stopped Claude's response in this thread. Mention @Claude to pick up again.` Worried the work was lost, he began retyping the whole request for a new thread.

He doesn't need to. In Claude Tag, the Claude app in Slack, that notice means someone selected **Stop** on the working indicator, which appears under a request while Claude handles it. The session behind the thread is intact, and a mention continues it. Owen only has to mention `@Claude` in the same thread. He should not send `@Claude !restart`, which abandons whatever the session was midway through.